The custom tool declaration in Claude Managed Agents (beta) is an entry with `"type": "custom"` in an agent's `tools` array, describing a tool that your own code runs. The API checks each field. No other tool on the agent may share its `name`, its `description` must contain text, and its `input_schema` must be free of reference keywords such as `$ref` and of top-level `oneOf`, `anyOf`, and `allOf`. The array itself stops at 256 entries.

```json
{
  "type": "custom",
  "name": "get_order_status",
  "description": "Look up an order in the internal fulfillment system by order ID.",
  "input_schema": {
    "type": "object",
    "properties": {
      "order_id": { "type": "string", "description": "The order ID" }
    },
    "required": ["order_id"]
  }
}
```